`mapping.md` is the per-payer design document that Claude writes under the LOAD-CLAIMS guide of the anthropics/healthcare fraud-detection skill:

```
~/.claude/data/healthcare/fraud-detection/ingest/<payer>/mapping.md
```

For every column of the canonical schema, it gives the expression over the payer's data that fills the column, or `NULL — not present in source`. Claude shows it to the user and gets sign-off before writing the converter. The parent directory `~/.claude/data/healthcare` can be overridden with `$CLAUDE_HEALTHCARE_DATA`.